**Workflow runs create threads in my Claude Managed Agents session. Should I add code that archives each one as it wraps up, while the run continues?**

Leave that code out. In Claude Managed Agents (beta), a workflow run is the server running a program that the primary thread's agent writes, and the server archives the run's session threads itself. You don't need to archive them, and you can't while the run is open.

There's no capacity reason to try either, since a run's threads are exempt from the limit of 25 child threads per session. If you already have archiving code for ordinary subagent threads, have it skip run threads. They are easy to spot in the thread list: `workflow_run_id` is `null` (`None` in Python) except on a run's threads.